A corporate secretary at a furniture manufacturer has a board meeting next week and dreads retyping the usual write-up in the company's own style. The board-minutes skill, part of the corporate-legal plugin in Anthropic's claude-for-legal GitHub repository, drafts board or committee meeting minutes in the user's house format. It learns that format from seed minutes, the documents from which the company's minutes template is extracted.

The skill auto-detects upcoming board and committee meetings from her calendar, asks for the agenda and any slides or pre-read materials, and produces a complete draft in the learned format. If the board acts by written consent in lieu of a meeting, the same skill handles that as well. As with every output of the plugin, the result is a draft for attorney review.